A checklist appears in a Slack thread after a person tags @Claude on a request there. Claude is the one who posts it, and Claude keeps it updated. The result of the request is shared in the same thread, so the request, the checklist and the outcome all sit in one place. This is how Claude Tag in Slack handles a request, and the feature is generally available on Team and Enterprise plans.